**Prefix check: what it compares and how it can fail**

The prefix check in the Claude API tests whether a thinking block, sent back as part of an earlier assistant turn, still follows the same content as before. Three things make up that prefix: the system prompt, the tool list and every earlier message. The block passes only while all three are unchanged. A failure might result in a 400 error or might not, so an application using Claude Fable 5.1 should identify and handle both cases instead of relying on an error to signal the problem.